**Our gateway takes traces at `/custom/traces`, not the standard OTLP path. Can the Claude API's OpenTelemetry export handle that?**

It can, through the optional **Traces endpoint URL** field of the destination, the Claude Console configuration that tells the API where to send spans. Look under **Advanced** in the **Traces** section.

Normally the API delivers to the **OTLP endpoint URL** plus `/v1/traces`. When your platform receives traces at a different URL, enter that URL in full, and the API uses it instead:

```
https://gateway.example.com/custom/traces
```

The host has to match the host of the **OTLP endpoint URL**. For this example, a base URL such as `https://gateway.example.com/otlp` satisfies that rule.